**When I ask Claude Sonnet 5.6 "how long will this take?", who does it imagine is doing the job?**

Usually itself. The Claude API tells Claude Sonnet 5.6 its approximate writing speed through a note added to the system prompt, and the model bases rough time estimates on that speed. For a task that you give it, the estimate generally assumes that the model does the work. Its plans might also omit timelines and waiting periods, like those in a rollout.

To get a timeline, request one and name who will do the work. For example: "Three engineers on my team will build this feature. Give me a timeline for them, including any waiting periods during rollout."